**A 29% saving from timing the prune**

A claims-processing agent on the Claude API went from about 149K tokens of context to about 14K between two claims, and its roughly 13K-token prefix kept coming from the prompt cache. The Claude Cookbook cost optimization guide, published August 9, 2026, reported $1.2820 for that run, 29% below the unmanaged agent loop. The client collapsed bulky tool results only at claim boundaries, with `cache_control={"type": "ephemeral"}` set. The technique is called jagged pruning. One caution applies: where a model runs a preserved thinking check, trim with server-side edits or drop the affected thinking blocks, because the edited history can cause a rejection.